# Worked example: one user's Claude Desktop migration

Priya's company moves Claude Desktop to the Enterprise Admin Console, which gives her a different inference provider from the one she used before. Automatic import, which copies earlier work on the device into the organization, is on. Her laptop runs Claude Desktop 7.37095.0.

**What arrives**

- Her projects, with descriptions, folders, and sidebar pins.
- A live artifact (an interactive page) with its earlier versions.
- A slide deck, because designs and slide decks need 7.37095.0 or later. The other items here need 5.11492.0 or later.
- Sessions she had imported from a Claude Desktop export or a folder, plus the projects and scheduled tasks of an export she imported with **Import as my own**.
- Memory, since she hadn't paused it.
- Her global instructions and **Instructions for Claude**, since she hadn't already set them in the organization.
- A weekly scheduled task with its history. A one-time task from last month doesn't come, because its time has passed.

**Where it goes**

The weekly task arrived turned on, so it runs on the console's provider at its next scheduled time. Memory and instructions reach that provider in new conversations. Old chats, tasks, and Code sessions reach it when she continues them, and chats and tasks also when Claude reads them from another conversation.

**What Priya sets up again**

- Links on each project's page, and access to a project's folder in Chat
- A design system she added on the computer
- Sidebar pins of sessions and scheduled tasks
- Marketplaces she added, their plugins, and optional organization plugins that were skipped
- Model and notification preferences
- Per-tool permissions (turned-off and ask-first choices carry over with 20.12914.0 or later)
- "Always allow" choices in Claude tab tasks and in scheduled tasks